**Worked example: a code review assistant across three sessions**

The Claude Cookbook memory tutorial (Claude Sonnet 4.6, May 22, 2025) built a reviewer from the memory tool, which stores files across conversations, and context editing, which clears old content from the current one. It described both as beta and required the flag shown in this Python loop, which also enables extended thinking:

```python
while True:
    response = client.beta.messages.create(
        betas=["context-management-2025-06-27"],
        model="claude-sonnet-4-6",
        messages=messages,
        tools=[{"type": "memory_20250818", "name": "memory"}],
        thinking={"type": "enabled", "budget_tokens": 1024},
        context_management=CONTEXT_MANAGEMENT,  # {"edits": [...]}
        max_tokens=4096,
    )
    messages.append({"role": "assistant", "content": response.content})
    tool_results = [
        run_tool(content)  # your application's executor
        for content in response.content
        if content.type == "tool_use"
    ]
    if not tool_results:
        break
    messages.append({"role": "user", "content": tool_results})
```

Each pass executes the `"tool_use"` blocks, returns their results in a `"user"` message and calls the API again, until a response asks for no tools.

**Session 1.** Claude Sonnet 4.6 found a race condition in a threaded web scraper and stored the pattern: symptom, cause, solution and red flags.

**Session 2.** In a new conversation, the model looked at memory before anything else. It recognized the shared mutable state in `self.responses.append(await coro)` inside an async client and applied the stored solution with no re-learning.

**Session 3.** Three reviews in a row took input from 6,611 to 9,052 tokens, and context editing cleared one thinking turn and then two. The file `/memories/review.md` was still on disk afterward. Context editing removes short-term content, meaning old thinking blocks and tool results, while memory files persist across sessions and can still be queried.